Customers of a bicycle repair chain attach either a warranty PDF or a snapshot of the broken part. The Rust backend uploads both kinds for Claude, and it currently wraps every attachment in the block type that was first written for the warranties.

The Files API in the Anthropic Rust SDK refers to an uploaded file by its ID, through a constructor named `from_file_id`. Which content block carries that ID depends on what the file is. A document such as a PDF uses `DocumentBlockParam::from_file_id`, and an image uses `ImageBlockParam::from_file_id`. The backend needs a branch that picks between them:

```rust
// warranty and photo are file objects returned by client.files().upload(...)
let warranty_block = DocumentBlockParam::from_file_id(&warranty.id);
let photo_block = ImageBlockParam::from_file_id(&photo.id);
```

Only the reference differs. Both kinds of attachment are uploaded through `client.files()`, which is used with no beta header.